`claude_tag` and `claude_projects` are the two `product_surface` product identifiers on Compliance API remote sessions that may have run outside Anthropic-managed environments. The first covers Claude Tag sessions started in Slack, including those on a self-hosted runner pool. The second covers sessions in the new projects experience, meaning a project's conversation and its threads, wherever they run. Both come from `/v1/compliance/apps/sessions/remote` for Claude Enterprise organizations, with coverage in beta.